The Files API list for a Claude Managed Agents (beta) session, filtered by passing the session ID as `scope_id`, shows output files shortly after the agent finishes writing them. In some cases that is a few seconds after the session goes idle. When an expected file is absent, list again after a short delay. A file that is listed has finished uploading.